**One status code for both outcomes**

Whether your AI security server wants a request to pass or to be blocked, it answers Anthropic with the same status: HTTP 200. In Inference hooks (Claude Enterprise only), where Anthropic asks that server to rule on inference requests and files, the JSON body holds the decision. A rejection can include a message and an identifier of your own, both optional:

```json
{
  "action": "deny",
  "deny_reason": "This request is not allowed by your organization's policy.",
  "reference_id": "scan_01HXPT4R9V"
}
```

The field that separates the outcomes is `action`. It is required, and setting it to `"allow"` lets inference or the file continue.